Two engineers at a logistics startup are splitting up their Claude Platform work. One is writing a service that asks Claude to summarize shipment delay notes. The other is writing a script for managing the company's Claude organization. Both put "get a key" on their task lists and assume they mean the same credential.

They don't, because Claude Platform has two kinds of API key. A Developer API key calls Claude, so it fits the summarizing service. An Admin API key manages an organization, so it fits the management script.

The question that separates them is what the code does: call Claude, or manage the organization. The engineer on the summarizer creates a Developer API key on the API keys page of the Claude Console (`platform.claude.com/keys/api-keys`) and sets it in `ANTHROPIC_API_KEY`.